Suppose an application gives Claude a weather tool and an addition tool. Something has to run each tool when Claude calls it, carry the cycle of requests and responses forward, manage the state of the conversation, and provide type safety and validation. All four duties can be left to one component of the Claude SDKs: the tool runner, currently in beta, which does them automatically.